# Worked example: porting a Text Completions call to Messages in Python

A script written for `anthropic` 0.x asks a question through Text Completions:

```python
from anthropic import AI_PROMPT, HUMAN_PROMPT

completion = client.completions.create(
    model="claude-2.1",
    max_tokens_to_sample=256,
    prompt=f"{HUMAN_PROMPT} Why is the sky blue?{AI_PROMPT}",
)
print(completion.completion)
```

Under SDK 1.x this cannot run. The method `client.completions.create()`, which called `/v1/complete`, has been removed along with both prompt constants and the `Completion` types, and `AnthropicBedrock` lost them too. The port to `client.messages.create()` goes piece by piece.

1. **The prompt.** The text between `HUMAN_PROMPT` and `AI_PROMPT` becomes the content of one `user` message. This prompt has nothing before the first `HUMAN_PROMPT`; if it held instructions there, they would go to `system=`. A prompt with several alternating turns would become alternating `user` and `assistant` messages.
2. **The limit.** `max_tokens_to_sample=256` is renamed `max_tokens=256`. Had the call set `stop_sequences=`, that argument would be copied over as it is.
3. **The model.** `claude-2.1` is retired, so the example switches to `claude-opus-5-6`.
4. **The output.** A message has no `.completion` string. Its `content` is a set of blocks, and the answer is rebuilt by joining the blocks whose type is `"text"`.

```python
message = client.messages.create(
    model="claude-opus-5-6",
    max_tokens=256,
    messages=[{"role": "user", "content": "Why is the sky blue?"}],
)
print("".join(block.text for block in message.content if block.type == "text"))
```

The import of `AI_PROMPT` and `HUMAN_PROMPT` is deleted with the old call.